Build a train set from the bottom scorers of a baseline eval run, then run it again, and its average tends to rise purely by chance, whatever was changed in the Claude API prompt. During iteration this looks like solid progress on train, yet the held-out test cases show no movement. That mismatch is the symptom to watch for. The statistical effect behind it is regression to the mean, brought on by selecting cases for their low baseline scores.